The `quote-build` skill in Anthropic's Claude for Manufacturing plugin sets limits on pricing sourced outside-processing lines, meaning vendor work priced from a buyer's recorded award. A quantity that no awarded break covers is named and never interpolated. An MOQ (minimum order quantity) above the quote quantity, or an expired validity, is flagged on the line. A bid that has no selection record is cited as "a supplier quote, not awarded".